**Authorization server cases on a Claude Enterprise MCP tunnel**

The OAuth authorization server of a tunneled MCP server needs special handling if it is inside your network or its source-IP allowlist blocks Anthropic. A route is a named server entry in the tunnel's proxy config.

| Authorization server has | Action |
| --- | --- |
| No route | Set up OAuth sign-in instead of the standard connector steps |
| A route, no split metadata | Set the Tunnel OAuth configuration instead of those steps |
| A route and split metadata | Use the standard steps |

In the last case, `authorization_servers` in the MCP server's `/.well-known/oauth-protected-resource` must list that route's hostname, or sign-in can fail. Edit the document if it doesn't.